### Middleware in request options and trace delivery health for PHP

PHP developers who want to set middleware through the Anthropic client's request options need version 1.20.0 of the Anthropic PHP SDK or later. That release, dated 2026-12-10, gave `RequestOptions` a method for the purpose, named `withMiddleware()`. Teams reading the delivery health of beta telemetry destinations got a new field on the same date: a `traces` entry under `delivery_health`, written as `delivery_health.traces`. It arrived for the beta telemetry destinations resource.